A nonprofit is ending the job of a salaried "Events Coordinator" in Seattle who never received overtime. Its people-operations lead wonders whether the pay arrangement will come up in the review.

It will. The termination-review skill in the employment-legal plugin (Anthropic's anthropics/claude-for-legal repository) fires its exempt misclassification flag only when all three conditions hold:

1. The employee works in a state with a high exempt salary threshold: CA, NY, WA, CO, AK, or another state listed as high-threshold under `## Wage & hour` in the plugin's CLAUDE.md.
2. The employee is classified exempt, meaning salaried with no overtime.
3. The title contains "supervisor," "lead," "coordinator," "analyst," "administrator," or "specialist", case-insensitive, or is an equivalent-scope title that the practice profile flags as risky.

Here the state is WA, the employee is exempt and the title contains "coordinator", so the flag fires.